Rui leads a small team that wants to start building applications on Claude, and he learns fastest by reading working projects. His plan is to find a complete example, study it, and perhaps put it on a server for customers by Friday.

The first half of that plan fits the anthropics/claude-agent-sdk-demos repository on GitHub. It holds multiple demo applications by Anthropic, each showing a different way to build an AI-powered application with the Claude Agent SDK. The set includes an email assistant, a chat UI and a multi-agent research system, among others.

The second half of the plan does not fit. The demos are intended for local development only, and they should not be deployed to production or used at scale. Rui can run them on his own machine to learn the approaches, but he should not put a demo in front of customers.